**Worked example: a new projection workbook under Anthropic's xlsx skill**

A user asks Claude for a new financial model with a sheet named `Assumptions Inputs` and a projection sheet, and states no styling preferences. The defaults in Anthropic's xlsx skill then apply, since they yield only to the user's instructions or to an existing file's conventions.

Suppose the projection sheet has a heading merged across several columns. In openpyxl, only the top-left anchor cell can be written, because each other cell in the range is a `MergedCell` with a read-only `.value`.

Base revenue is typed on the inputs sheet in blue text (`0,0,255`), the color for hardcoded inputs and scenario levers. Key assumptions and cells the user should fill in get yellow fill (`255,255,0`). The projection sheet pulls the figure across:

```python
sheet['B5'] = "='Assumptions Inputs'!$B$5"
sheet['C5'] = '=B5*(1+$B$6)'
```

The quotes around the sheet name are required because it contains a space, and the reference evaluates to `#VALUE!` without them. Cell `B5` is green (`0,128,0`) as a link to another sheet, and `C5` is black as a formula. Red (`255,0,0`) would mark a link to another file.

The growth rate has its own labeled cell at `B6`, so `=B5*1.05` never appears. The same formula pattern continues across every projection period, as the skill names a lone edited cell mid-row the commonest silent error. Any denominator that can be zero is guarded.

For totals and lookups, the skill prefers Excel-2007-era functions that need no prefix: `SUMIFS`, `INDEX`, `MATCH`, `IFERROR` and `SUMPRODUCT`. LibreOffice does the recalculation and implements fewer functions than Excel, and a formula it cannot evaluate stays without a value until Excel opens the file.